An endpoint administrator at a retail chain manages about nine hundred laptops bought over several years, covering six hardware models. She is about to roll out Claude Desktop on third-party (3P), the standard app with a managed configuration for third-party inference, and she would rather not learn from help-desk tickets that one model can't cope.

The Claude Desktop readiness check fits here. This standalone program needs no installation or sign-in, and it confirms whether a device can run the virtual machine that Claude uses for tasks. For a fleet deployment, the advice is to run it on one device of each hardware model before the broad rollout. She pulls six laptops, one per model, and runs the matching download on each. A ready Mac or Windows device reports **This computer is ready for Claude's workspace**, and any unsupported model is identified early.